# Three pairs of strings that must agree in Idira SWA federation with Claude

When a workload trades its Idira Secure Workload Access (SWA) JWT-SVID, a short-lived token carrying its SPIFFE ID, for a Claude API access token through Workload Identity Federation, three values each appear in two places.

**Issuer.** One copy is derived from the trust domain's settings, which the Secrets Manager API returns to a caller holding a Secrets Manager access token:

```bash
curl -sS "https://acme.secretsmgr.cyberark.cloud/api/swa/trust-domains/prod.example.com" \
  -H "Authorization: Token token=\"$TOKEN\"" \
  -H "Accept: application/x.secretsmgr.v2+json"
```

The response includes the OIDC discovery URL; without its `/.well-known/openid-configuration` ending, that is the issuer URL. The second copy is the `issuer` field of the discovery document, and the two must be exactly equal. Fetch the document unauthenticated and from outside your network, since the test is whether Anthropic can obtain the public keys. Then request its `jwks_uri` and confirm that `keys` has entries.

**Subject.** The SPIFFE ID that SWA assigns is repeated in full in the federation rule's `match.subject_prefix`, which restricts access to one workload. When spiffe-helper fetches the token and writes it to a file, SWA identifies spiffe-helper, so the ID reflects where that program runs. On Kubernetes the default template is `spiffe://<trust-domain>/<node-group>/ns/<namespace>/sa/<service-account>`, filled with the pod's namespace and Kubernetes service account.

**Audience.** The rule expects `https://api.anthropic.com`, and spiffe-helper's `helper.conf` requests it:

```json
"match": {
  "subject_prefix": "spiffe://prod.example.com/k8s-nodegroup/ns/my-namespace/sa/my-service-account",
  "audience": "https://api.anthropic.com"
}
```

```text
jwt_audience = "https://api.anthropic.com"
```